**The wall-clock ceiling and stream liveness**

The wall-clock ceiling in a Claude API eval harness is a hard limit on each case's total time, and it must be independent of stream liveness. A hung streaming connection can emit keepalives indefinitely. Those keepalives defeat an inactivity timer, which waits for silence, and the worker slot stays occupied. Only a ceiling on total case time reclaims the slot.